Printing the `request-id` header alongside the response body, then obtaining the parsed message, takes three awaits on an async client in the `anthropic` Python SDK 1.x. One is for the request, one for the text and one for parsing. In 0.x only the request was awaited, followed by bare `raw.text` and `raw.parse()`. The entry point in both versions is `messages.with_raw_response.create`.

```python
raw = await client.messages.with_raw_response.create(...)
print(raw.headers["request-id"], await raw.text())
message = await raw.parse()
```